**The same Claude Tag API request works on my laptop and gets 403 inside a Claude sandbox. Same key. What gives?**

Look at whether the body has `error.details.error_code`. If it has none, the sandbox is a likely cause: the Claude Tag API (beta) can return a codeless `403` when the request comes from a Claude sandbox with restricted network access. Send it from outside the sandbox. Organizations with a customer-managed encryption key can also get codeless `403` responses on a Bundle's repositories, plugins, credentials or domain entries.

When a code is present, it's an access error with one of three roots: the kind of key, the key's scopes, or a change that your organization can't make. For example, `api_key_scope_missing` means the key lacks `read:claude_tag` for a read or `write:claude_tag` for a change.